**`Ctrl+O` and the transcript viewer**

In Claude Code, pressing `Ctrl+O` opens the transcript viewer. This is where to read the error that a failed command produced, including a command that failed under Bash sandboxing, the feature that limits where Claude's shell commands can write and which hosts they can reach. The exact error text, such as `CONNECT tunnel failed, response 403` or `Read-only file system`, points to the matching fix.